**`egressProxyPacUrl`**

`egressProxyPacUrl` is a managed configuration key for Claude Desktop on 3P (version 1.44121.1 or later) that pins a PAC (proxy auto-configuration) script. It takes an `http://` or `https://` URL, for example `http://wpad.example.com/proxy.pac`. The app evaluates the script for each request. The agent, which is the Claude Code engine running each session, receives the single proxy that the script returns for your inference endpoint. On macOS and Windows, the sandboxed shell that runs task commands is handed a copy of the script when the sandbox starts and evaluates it per request itself.